Whatever value `expiresInSeconds` holds when a file is uploaded to the Claude Files API is the value it keeps: the expiry can't be changed later. The setting, found on `FileUploadParams.builder()` in the Anthropic Java SDK, takes 3,600 to 7,776,000 whole seconds counted from the upload. After that time has passed, a message that references the file fails. Expiry nevertheless carries no guarantee of deletion.